A price-comparison app for bicycle parts gets a response from Claude asking for two lookups at once. The developer's queue worker is built to send each answer in its own request as soon as it is ready.

For programmatic tool calling on the Claude API, gather them first. In this feature Claude's code calls your tools from a code execution container (tool version `code_execution_20260120` or later) and pauses for the output. When a response pauses, answer all pending programmatic calls in a single user message, one `tool_result` block per `tool_use` block:

```json
{
  "role": "user",
  "content": [
    {"type": "tool_result", "tool_use_id": "toolu_abc123", "content": "[{\"price\": 42}]"},
    {"type": "tool_result", "tool_use_id": "toolu_def456", "content": "[{\"price\": 39}]"}
  ]
}
```

Send it with the full history, the container ID and the original tools. If the code pauses again afterward, do the same thing for the new set of calls.